# Porting notes: reusing webhook habits with Claude Managed Agents

Developers who have integrated webhooks from other services often bring a verification helper with them. Managed Agents webhooks, the HMAC-signed POST requests that Anthropic sends when a session or vault resource changes state, call for a few of those habits to be dropped.

| Habit | What Managed Agents requires |
|---|---|
| Read one `X-Webhook-Signature` header | Each delivery has `webhook-id`, `webhook-timestamp` and `webhook-signature`. The single header is not the wire format. |
| Compute the check by hand | Call `client.beta.webhooks.unwrap()` from the SDK. |
| Parse the JSON first, then verify | Verify the raw body. The parsed event is the return value of `unwrap()`. |
| Treat a valid signature as sufficient | Payloads more than about 5 minutes old are rejected by `unwrap()`. |

The third row is easy to miss. A MAC (message authentication code) is tied to the exact bytes of the body. Flask's `.get_json()` and Express's `.json()` parse the body, and serializing the result again changes those bytes, so a genuine delivery fails verification. With the Python SDK and Flask, the correct call takes the unparsed text and forwards the headers untouched:

```python
event = client.beta.webhooks.unwrap(
    request.get_data(as_text=True),
    headers=dict(request.headers),
)
```

This one call does three jobs: it verifies the signature, it refuses stale payloads, and it returns the event. The age check matters during testing. A request that was captured an hour ago and replayed against a local server is rejected even when its body and headers are intact, because it is well past the limit of roughly 5 minutes.

Other SDK languages expose their own binding for `beta.webhooks.unwrap`. Use that binding, and do not hand-roll verification.